Anthropic's Complete Guide to Building Skills for Claude includes a development checklist that covers the content of a skill as well as its file naming and format. Four items deal with that content: the instructions are clear and actionable, error handling is included, examples are provided, and references are clearly linked. The builder confirms each of them during development, ahead of the separate checks that come before upload.